**Q: I've got Claude Code in `acceptEdits` mode, yet it asked permission before touching my `.npmrc`. I'm guessing that's deliberate for config files like this?**

Your guess is correct. Claude Code 2.1.160 made `acceptEdits` mode prompt before writing build-tool config files that grant code execution. The files and directories it covers include `.npmrc`, `.yarnrc*`, `bunfig.toml`, `.bazelrc`, `.pre-commit-config.yaml` and `.devcontainer/`. That list is a set of examples and is not exhaustive, so other build-tool config files of the same kind may also trigger the prompt. The common factor is that the file grants code execution, which is why `acceptEdits` asks before writing it.